**To keep our CI pipeline from waiting on anyone, I plan to make my TypeScript event loop reply `allow` whenever a Claude Managed Agents tool call asks for approval. Any downside?**

Don't do that: answering `allow` to every paused call is something you should never do. The pauses come from the toolset's permission policy. With `permission_policy: { type: "auto" }` in the agent's `agent_toolset_20260401` configuration, a tool call can stop and wait for your approval, and the loop that reads the session's event stream is where your application answers it.

A CI pipeline is an unattended run, and the rule for a run that nobody is watching is to answer `deny`. Have the loop handle the approval, as you planned, but make `deny` its reply in that pipeline.